Turning changelogs into polished text calls for two components in Anthropic's agent-sdk-workshop: `code` tools do the reading, and the `writer` sub-agent refines the result. That design is the release notes writer. Answering questions from employees calls for something like customer-support in a lighter form, which is the internal help desk. Both appear among the ideas for participants who are stuck in the workshop's Freeform breakout, where nothing is pre-selected.